**Q: Fastest way to get the CopilotKit finance assistant quickstart running?**

Let Claude Code guide the setup. From the quickstart's directory, `managed-agents/copilot-kit-ag-ui` in anthropics/claude-quickstarts, run:

```sh
claude "walk me through setting up this demo"
```

Claude Code reads the project's `CLAUDE.md` file and takes you through three stages: the prerequisites, provisioning, and the first conversation with the finance assistant. The README presents this as the fastest route. It also documents a manual path, with the commands listed one by one, for people who prefer to set up the Claude Managed Agent and the CopilotKit chat app by hand.